A graduate student cleaning survey data sees three proposed follow-ups above her input box. The second is nearly right, but she wants to change a file name before anything is sent. On other turns, none of the proposals fit and she wants them gone.

The next-steps plugin from the anthropics/claude-plugins-community repository handles both cases with the number keys. From an empty prompt box, pressing `1`, `2` or `3` writes the matching suggestion into the box as a draft. Clicking a suggestion has the same effect. She can then edit the draft and press Enter herself to submit it. Pressing `0` dismisses the suggestions.

In her case, she makes sure the box is empty, presses `2`, corrects the file name in the draft, and presses Enter. On a turn where nothing fits, she presses `0`.